One subtitle out of thousands came back wrong in a film-subtitling pipeline, and the engineer wants to report it to Anthropic. Her draft report identifies the call by time of day and the opening words of the prompt.

The value to log for such a report is the request ID. Every response object in the Anthropic Python SDK exposes it as `_request_id`, populated from the `request-id` header. It is a string with a `req_` prefix, such as `req_018EeWyXxfu5pfWkrYcMdjWG`.

```python
import anthropic

client = anthropic.Anthropic()
message = client.messages.create(
    model="claude-opus-5-6",
    max_tokens=1024,
    messages=[{"role": "user", "content": "Shorten this subtitle: We must leave before dawn."}],
)
print(message._request_id)
```

The leading underscore can look like a warning to stay away, but the property is public. Writing it beside each subtitle's row in the pipeline log gives her the ID to quote.